The Zoho Books plugin for Claude, which connects Claude to a user's accounting data in Zoho Books, exposes four tools. Its Claude marketplace listing names them as `ZohoMCP_executeTool`, `ZohoMCP_getFeatures`, `ZohoMCP_getSchema` and `ZohoMCP_listTools`. All four names begin with the same prefix, `ZohoMCP_`, followed by executeTool, getFeatures, getSchema or listTools.